**How to add a Python MCP server to Claude Code for all your projects**

These steps give Claude the tools of an MCP (Model Context Protocol) server written in Python, here a room booking server named `rooms`, in every project you open.

1. Install uv, Astral's Python package manager. It provides the `uvx` command.

2. Add the server at user scope, replacing `/path/to/server.py` with the full path on your computer:

```bash
claude mcp add --scope user rooms -- \
  uvx --from "mcp[cli]==2.4.0" mcp run /path/to/server.py
```

The lone `--` is a divider. Claude Code reads what precedes it: the scope, and the name `rooms` that labels the server's tools. What follows it is the command that starts the server. At user scope that command runs in each project you open, so it must work from any folder. The full path handles that for the file, and `uvx` handles it for the MCP Python SDK by installing it in a temporary environment that neither needs nor changes anything in the project. `==2.4.0` pins the tested version, and `[cli]` adds the SDK's command-line tools.

3. If the server needs another package such as `requests`, put `--with requests` right after `uvx`. A copy installed with pip isn't in the temporary environment.

4. Read the two reply lines. One begins with `Added`, and the other begins with `File modified:` followed by the full path of `~/.claude.json`. The command has been saved at this point, but not run, so a wrong path would surface only mid-session when Claude lacks the tools.

5. Run `claude mcp list`, which tries to connect to every MCP server. `✔ Connected` means the server started and is ready, and `✘ Failed to connect` means it didn't start. During a session, `/mcp` shows ✔ or ✘ for each server.